**`plugin.json` stored in Git LFS**

A plugin's `plugin.json` file should be committed as a regular file in a marketplace repository for Claude Desktop on 3P. If it is stored in Git Large File Storage (LFS) instead, the plugin can be missing from the **Plugins** page even though the marketplace loads. Claude Desktop doesn't fetch files held in LFS and installs a placeholder in their place, so the fix is to move the file out of LFS.